A developer at an online language school is told to connect Claude to the course catalog server using a build with some history behind it. She sees version 3.0.0 and starts hunting for an earlier published chart in the 3 line, and for an older Compose file to compare with.

Neither was published. Release 3.0.0 of the MCP tunnel stack in Claude Enterprise came out on December 15, 2026, and it is a first on two counts. No release of Helm chart 3 was published before it, and it is also the first published release of the reference Docker Compose file, used for deployments on Docker Compose.

It is also the oldest release that Anthropic supports, since support covers Helm chart 3.0.0 and later. For her change ticket, she can record release 3.0.0, dated December 15, 2026.